What a matter is called, who is on the other side, what kind of dispute it is, which role the user's organization holds and where it is being heard are the opening questions for a new matter in Anthropic's claude-for-legal litigation-legal plugin. Kinds of dispute are limited to `contract | employment | ip | regulatory | investigation | product | other`, and roles to `plaintiff | defendant | claimant | respondent | investigated`. The venue may be a court, an arbitration forum or a regulatory body. Together these form the identification step of `/matter-intake`.